**Collecting results under unique local names (Python)**

Saving outputs by file name is unreliable on a self-hosted Claude Managed Agents server, since names within a session can repeat. Use the file ID as the local name. Skip your own uploads too, which are listed but not downloadable. With the preview Files API and a Python `client` pointed at your server, `client.beta.files.with_streaming_response.download` streams each output:

```python
betas = ["managed-agents-2026-04-01", "self-hosted-files-2026-12-09"]

for file in client.beta.files.list(scope_id=session_id, betas=betas):
    if file.downloadable:
        with client.beta.files.with_streaming_response.download(
            file.id, betas=betas
        ) as content:
            content.stream_to_file(file.id)
        print(f"Saved {file.filename} as {file.id}")
```